# Tracing Claude API timing and tokens without prompt text

Suppose you want OpenTelemetry traces of Claude API traffic that show how long each step took, what its status was, and how many tokens it used, with prompts and responses left out. Keeping the default content mode gives you that. Identifiers are exported too, along with developer-written text such as agent names and descriptions, tool names and descriptions, and MCP server names. This default mode is called Metadata only, and its value in the Anthropic SDK is `metadata_only`.